**Early webhook deliveries that cannot be verified yet**

A newly created Anthropic organization webhook endpoint may receive signed requests before its receiver has any way to check them. Sending can begin from the moment of creation, while verification has to wait until the user regenerates the signing secret through the API and stores the returned value. The warning applies to endpoints represented by `anthropic_beta_organization_webhook` in the public beta Anthropic Terraform provider, where Terraform does not store the secret.